An IT manager proposes AI that monitors staff activity and tells the AI governance counsel, "No customers will ever see it, so this should be easy." Anthropic's claude-for-legal repository answers this argument in the use-case-triage skill of its ai-governance-legal plugin. The skill holds that "It's just internal" doesn't change the analysis. Its reason is that internal AI use affecting employees, such as screening, monitoring and evaluation, is often higher-risk than customer-facing AI. When a user implies that internal scope lowers the risk, Claude is told to flag the point. The manager's monitoring proposal is one of the three employee-facing uses the skill names, and its internal scope gives it no lighter treatment.